Rafael is building a status panel for user profiles that use Claude on Google Cloud's Agent Platform. It should show whether each key and bucket setting is on, along with any retired keys, and he needs to know where those values appear.

They come back from the Claude API's beta endpoint Update Google-Managed Data Controls (`POST /v1/user_profiles/{user_profile_id}/providers/google/data_controls`). Its example response contains these two objects:

```json
{
  "cmek": {
    "retired_keys": [
      {
        "expires_at": "2026-09-29T09:14:03Z",
        "external_key_id": "ekey_01SDCCSbTxrXDpWc1phhtcfK",
        "region": "us"
      }
    ],
    "type": "disabled"
  },
  "storage": {
    "retired_buckets": [],
    "type": "disabled"
  }
}
```

`cmek` is the customer-managed encryption key control. It reports a `type` and a `retired_keys` list, where an entry gives `external_key_id`, `region` and `expires_at`. `storage` is the customer-owned storage control, with its own `type` and a `retired_buckets` list that is empty in this example. Rafael's panel reads each `type` for the on or off state.